A Claude Code cloud session is a run of Claude Code on cloud infrastructure, and by default Anthropic manages that infrastructure. You select a GitHub repository and submit a task. Claude clones the repository into an isolated virtual machine, makes its changes there, and pushes a branch for you to review. No local setup is needed. Cloud sessions come with Pro, Max, Ultra, and Team plans, and Enterprise users get them with a seat that includes Claude Code.